When a Claude Managed Agent should read its memory store, what it should write there and how it should arrange the files can all be steered with a piece of text that is added to the system prompt. That text lives in the optional `prompt` field of the resource object that attaches the store to a session:

```json
{"type":"memory_store","memory_store_id":"<id>","prompt":"...","access":"read_write"}
```

Participants in Anthropic's "Agents that remember" workshop are invited to edit this field and run the sessions again to see if the store's file structure comes out differently. The workshop's phrase for `prompt` is "the lever you'll iterate on."